Claude Enterprise comes last among the cases that decide where a customer-managed encryption key (CMEK) turns on Access Transparency, the record of Anthropic personnel access. It applies if the organization neither offers Enterprise Frontier Safeguards to customers nor falls under Claude Platform, Claude Platform on AWS, or Claude Models on Google Cloud (Anthropic managed). Attaching a key then enables the feature for the whole organization, though claude.ai content is not covered. Under every case, other organizations with the same parent organization are left unaffected.